Skills enabled on your claude.ai account are loaded by the cloud threads of a Claude project, which are the tasks Claude runs as cloud sessions from the project conversation. Enabling a skill for the account is how you make it available to those threads, since a skill installed only on your machine doesn't reach them. One exception applies: some threads in a self-hosted environment don't load the account's skills. Projects are in public beta on Pro, Max, Ultra, Team, and Enterprise.